An agent that has to read a codebase and then open a pull request needs two things from Claude Managed Agents, which is in beta. To put the code in front of the agent, mount the GitHub repository into the session's sandbox as a session resource of type `github_repository`. To let it create the pull request, connect it to the GitHub MCP server. The mount supplies the files, and the MCP connection handles pull requests.